**Do project rules reach delegated work?**

Fatima has been copying her team's coding standards into every custom helper she writes for Claude Code, worried that they would otherwise never see them. The copies keep drifting out of date.

The copying is usually unnecessary. A subagent that isn't a fork loads every level of the CLAUDE.md hierarchy, the layered instruction files, that the main conversation loads. That includes `~/.claude/CLAUDE.md`, project rules, `CLAUDE.local.md`, managed policy files, and any `AGENTS.md` files loaded as project instructions. Standards kept in those files already reach her custom subagents, so she can delete the duplicates. There are exceptions: the built-in Explore, Plan, and `web-fetch` agents skip these files, and a subagent whose definition sets `omitClaudeMd` loads only the managed policy files, or none when the definition comes from managed settings.